`result.message` contains the reply when a Message Batch entry in the Claude Ruby SDK has the result type `:succeeded`. Its `content` is a collection of blocks, and joining the text of the `:text` blocks produces the reply string. Its `stop_reason` needs a look too: `:succeeded` also covers replies that were refused or cut off.

```ruby
result = entry.result
if result.type == :succeeded
  text = result.message.content.filter_map { |block| block.text if block.type == :text }.join
  puts "#{result.message.stop_reason}: #{text}"
end
```